Praxis AI is a small education company in North America, led by CEO David James Clarke IV. It uses Claude in Amazon Bedrock to build AI-powered digital twins of professors, which are virtual teaching assistants for higher education. Anthropic's case study on the company describes the twins as giving students personalized support around the clock, improving engagement and performance, and lightening the load on faculty.